**Memory versions on Amazon Bedrock**

A memory version, in the beta Claude API on Amazon Bedrock, is one entry in the history of a memory held in a memory store. Every change to a memory adds one version. The route by which the change arrived makes no difference: an edit made through the API adds a version, and so does an edit made through a memory tool. Versions are represented by the `BetaManagedAgentsBedrockMemoryVersion` object.